**Reading limits tied to a service, a group or a seat type**

A university IT administrator, Kwame, is labelling rows in a spending dashboard and needs the right field name for caps connected to a service, an access group or a seat level. His data comes from `anthropic_effective_spend_limits`, a data source in the public beta Anthropic Terraform provider.

Under both `items.scope` and `items.source`, three variants each carry one read-only String attribute. The `organization_service` variant has `service`, the `rbac_group` variant has `rbac_group_id`, and the `seat_tier` variant has an attribute that is also named `seat_tier`.

```
items.scope.organization_service.service
items.scope.rbac_group.rbac_group_id
items.scope.seat_tier.seat_tier
```

Kwame replaces `scope` with `source` to get the matching paths under `items.source`. The names follow no single pattern: only the group attribute ends in `_id`, and the seat tier path repeats its name.